Staff at a bicycle-rental company get logged out of Claude in two ways: an owner clicks **Sign out everywhere** on the Members page, or the support tool uses the Admin API's sign-out request, which is in beta for Claude Enterprise. A developer building a monthly support summary wants one count that covers both.

A single event name does it. Each completed API sign-out is recorded as `org_user_trusted_devices_revoked`, and the **Sign out everywhere** action records the same event. It appears in the audit log export that owners download in claude.ai, so the summary script can filter that export on the name.

If the organization has the Compliance API, the event also appears in the Activity Feed, with counts of the trusted devices and sessions that the request ended. A request that stops partway is absent from the audit log, so it won't be in an export-based count.